**Q: What does `/effort` do in Claude Code, and how do I undo a level I saved earlier?**

The `/effort` command changes the effort level, which controls how much Claude reasons, and it has three forms for that:

```
/effort
/effort high
/effort auto
```

With no arguments, it opens an interactive slider. Followed by a level name such as `high`, it sets that level directly. The third form is your undo: `/effort auto` clears your saved level for the active model.

Claude Code saves levels per model, so each model keeps its own. In an interactive session on your machine, typing `low`, `medium`, `high`, or `xhigh` after `/effort` saves it as your default, whereas `max` lasts for the session only.